Under the Ask-Once, Then Route Convention, which the `pre-meeting` skill of the Claude for Financial Advisors plugin uses when two connected systems hold the same data, a household name that fails to resolve in the first system is not a reason to search the second. Claude asks which system is the book of record as soon as the first search returns, whether it brought back a match, several candidates, nothing or an unreadable error. The skill's reason is that which system holds the household is the advisor's to say.